**Q: What does a failure look like in a Managed Agents session's event list, and how do I know what to do about it?**

Problems during session execution show up as `session.error` events in the Claude API's Managed Agents beta. The event's `error` object is one of 20 variants. Variants such as `unknown_error` and `model_overloaded_error` have a `type`, a human-readable `message` and a `retry_status`, which tells the client what to do next. An example `error` value:

```json
{
  "type": "model_overloaded_error",
  "message": "...",
  "retry_status": { "type": "exhausted" }
}
```

`retry_status` is an object whose `type` is `retrying` (the server retries, so wait), `exhausted` (this turn is dead and you may send a new prompt) or `terminal` (the session will be terminated).